**Connecting a test script to a built stdio MCP server**

To smoke-test a stdio server made with the MCP TypeScript SDK v2, a script has to start `dist/index.js` as a child process and speak to it as a client. Three settings describe the child: `command: "node"`, `args: ["dist/index.js"]`, and `env`, its environment variables. They are passed to the constructor of `StdioClientTransport`, imported with `getDefaultEnvironment` from `@modelcontextprotocol/client/stdio`.

```typescript
const client = new Client({ name: "smoke-test", version: "1.0.0" });
await client.connect(new StdioClientTransport({ command: "node", args: ["dist/index.js"], env }));
```

The object that connects is a `Client`, imported from `@modelcontextprotocol/client` and constructed beforehand.